A plain `foreach ($runner as $message)` is all PHP needs to walk through the messages of an automated tool-use exchange with Claude. The object being iterated is the SDK's beta tool runner, which executes tools when they are called and handles the requests and responses. Setting it up for Claude Opus 5.6 uses four named arguments, with the token limit written in camel case as `maxTokens`:

```php
$runner = $client->beta->messages->toolRunner(
    maxTokens: 1024,
    messages: [['role' => 'user', 'content' => 'Search for information about the climate of San Francisco.']],
    model: Model::CLAUDE_OPUS_5_6,
    tools: [$searchDocuments],
);
```

The factory method is `toolRunner`, reached through `$client->beta->messages`.